Logging in with `ant auth login --profile admin --admin` is an interactive way to get an access token with the `org:admin` scope, suited to an administrator working in a shell. Automation such as a CI pipeline that calls Claude Platform's Admin API, the interface for managing members, workspaces, invites and API keys, should get that token differently. For CI and any other non-interactive workload, mint the token with Workload Identity Federation (WIF).